A customer-experience researcher is skeptical that users notice which AI company sits behind a feature. She asks whether any product has measured user reactions before and after such a change.

Bubble, a no-code app development platform, reported that comparison in its Claude customer case study. After Bubble switched to Claude from its previous model provider, user satisfaction with AI-driven edit requests increased by approximately 30%. These are the requests users make to Bubble's AI editing agent to change their apps. Positive feedback rates climbed from roughly 70% to roughly 90%. The case study credits two contributors: latency improvements, meaning faster responses, and better quality in generating components and user interfaces. All of these figures are approximate, and the comparison is against Bubble's own previous provider, which the case study does not name.